# Where a tool's JSON schema comes from

A tool definition for Claude consists of a name, a description and an `input_schema`, a JSON schema that lists the parameters. With the tool runner, the beta helper in Anthropic's SDKs that executes tools automatically, the author of that schema depends on the language.

**PHP: the developer writes it.** A `new BetaRunnableTool(definition: [...], run: ...)` carries the schema literally. The `definition` array has the keys `name`, `description` and `input_schema`, and the `run` closure sits beside it.

**Ruby: it is declared field by field.** A subclass of `Anthropic::BaseModel` lists each parameter with `required` or `optional`, a type, and a `doc:` string. A fixed set of choices uses `EnumOf`.

```ruby
class GetWeatherInput < Anthropic::BaseModel
  required :location, String, doc: "The city and state, e.g. San Francisco, CA"
  optional :unit, Anthropic::InputSchema::EnumOf["celsius", "fahrenheit"],
           doc: "Temperature unit"
end
```

**Java: it is generated from an annotated class.** Jackson's `@JsonClassDescription` supplies the tool description, and every public field takes a `@JsonPropertyDescription`, as in `@JsonPropertyDescription("First number") public double a;`. The class name, converted to snake case, becomes the tool name. A class `CalculateSum` with fields `double a` and `double b` produces this definition, including the strict flag and the ban on extra properties:

```json
{
  "name": "calculate_sum",
  "description": "Add two numbers together",
  "input_schema": {
    "type": "object",
    "properties": {
      "a": { "description": "First number", "type": "number" },
      "b": { "description": "Second number", "type": "number" }
    },
    "required": ["a", "b"],
    "additionalProperties": false
  },
  "strict": true
}
```

**Rust: no runner is involved.** The Rust SDK has no tool runner, so none of these helpers apply. Rust programs use the manual tool-use loop, in which the developer's own code handles tool calls, tool results and the conversation.